"[LOGO NOT PROVIDED - please supply company logo]" is the flag raised to the user when a pitch deck needs a company logo and the task materials do not include one. When a logo file has been supplied, that file is the one to place on the slides. Both instructions to Claude come from the pitch-deck skill in the Pitch Agent plugin, which Anthropic publishes in its anthropics/financial-services repository for filling investment banking PowerPoint templates.